This error appears in Claude Code when an HTTP MCP server was added with a URL that is missing its path:

```plaintext
rooms-http: http://localhost:8000 (HTTP) - ✘ Failed to connect — MCP endpoint not found at http://localhost:8000. Check the URL in your MCP config.
```

The MCP Python SDK's default path is `/mcp`, so the URL should read `http://localhost:8000/mcp`. With the correct URL, the line ends in "✔ Connected" instead. The command that prints either result is `claude mcp list`.